**marketing-claims-review and substantiation**

The marketing-claims-review skill in Anthropic's claude-for-legal repository does not substantiate claims, meaning it does not supply the evidence behind them. It identifies which claims in the copy need substantiation and who has the data. Its output template carries this in a table headed "Substantiation needed before ship", with the columns Claim, Need and From whom, where the last names a PM, data team or engineering.